**Two sessions around the moment capture began**

Consider two Claude Code sessions on Claude Enterprise users' machines. The first ended the day before capture started for the organization, so it has no captured call and is never listed. The second was in progress, kept making calls, and is listed with a `created_at` equal to its first captured call rather than its real beginning. Even a listed session can contain messages marked unavailable, for instance because Anthropic's data-handling policies withhold the content. These rules apply to the Compliance API endpoint `GET /v1/compliance/apps/sessions/local`.